**Rubric principle: describe the goal, not the steps**

"Describe the goal, not the steps" guides rubric writing for Outcomes, the grading feature of Claude Managed Agents (beta). A rubric that prescribes one specific command fails silently if that command isn't available, and the check you cared about is never carried out. Define what counts as proof instead. The grader, the agent that applies the rubric, has the writer agent's full toolset and can locate the proof itself.